`XML parsing error: mismatched tag` is the error logged during the end-to-end evaluation in the recorded run of the Claude Cookbook guide "Retrieval augmented generation" (July 2, 2024):

```
ERROR:root:XML parsing error: mismatched tag: line 9, column 2
```

It appeared on a question about combining XML tags with chain-of-thought prompting. The judge, Claude 3.5 Sonnet, returned its verdict as XML, and its explanation mentioned `<thinking>` and `<answer>` as literal text with no closing tags. The case shows that parsing a judge model's verdict as strict XML can fail.